**Which field on a Compliance API session object holds the tokens used? I can't spot it.**

There isn't one. Token usage and cost are absent from both session families in the Claude Enterprise Compliance API: local sessions, which run on users' machines, and remote sessions, which run in the cloud. Those endpoints return session metadata and transcripts. For usage and spend figures you have two other places to look. The Claude Enterprise Analytics API provides token usage and cost. OpenTelemetry logging, available for Cowork and Claude Code, also includes them and streams the data to an OTLP collector that you run.